After retiring an old token service, an agency's administrator removes it from the console and tries to register a new address for Claude to use from Slack. She is still at the limit, and the old address shows up in a table where she didn't expect it.

Claude Tag's federated agent access allows 5 registered addresses. An authorization server's audience address, which is its issuer identifier or, if that was left empty, its token endpoint URL, stays listed in the **Gateways** table after the server is removed. It frees its place among the 5 only when it is removed there too, so she removes the entry from **Gateways**.

One more rule affects her plan: a registered address can be connected as a gateway or as an authorization server, not both. If she needs one of each, they need separate addresses.